A game studio's bug-fixing agent runs on Claude Fable 5.1, chosen as the safe option for quality. Finance now asks whether a cheaper model could close the same tickets.

Claude Opus 5.5 is worth testing. On Anthropic's SWE-bench Pro subset, a coding benchmark with scores not comparable to the public leaderboard, each model ran at its default effort, the setting that trades cost against intelligence. Opus 5.5 at `medium` solved 92.8% of tasks for $0.22 per solved task. Fable 5.1 at `high` solved 92.3% for $1.19, in a single run. Opus 5.5 cost about a fifth as much, and the scores match inside run-to-run noise.

Both models largely saturate that subset, meaning little room is left to separate them there. The studio should replay its own tickets, especially the hardest ones, through both models and compare cost per solved ticket.